`allowedProviders` in an SSH host's Claude Code managed settings affects whether Claude Desktop's `/resume` works for sessions saved on that host. If the host has managed settings, they must hold the session to Amazon Bedrock. One way is an `allowedProviders` list with only `bedrock` and `mantle`. The other is to have no such list and set:

```json
"parentSettingsBehavior": "merge"
```

The condition applies only to a host that has Claude Code managed settings.